**Two architecture patterns for Claude agents in finance**

Anthropic's financial services guide to building autonomous AI agents takes up system design in Chapter 05, titled "Architecture patterns and agentic system design". The chapter is written for financial institutions implementing Claude in Bedrock. It says that these institutions can choose among several proven architecture patterns, and that each pattern is designed for different organizational needs and maturity levels. A pattern, in the guide's sense, is a blueprint for deployment, and the blueprints cover a range that begins with simple proof-of-concept implementations and reaches enterprise-wide AI ecosystems.

The first pattern is the single-agent deployment model, which concentrates on one specific use case. The guide calls it perfect for an institution's first production agent and recommends beginning there, so that value is proven before any scaling takes place.

The second pattern, multi-agent orchestration, is presented as the way to scale up. In this design, specialized agents collaborate within sophisticated workflows to solve complex financial problems. Comprehensive due diligence and multi-asset portfolio optimization are the two examples that the guide gives.

The patterns therefore differ in scope: one addresses a single use case, and the other brings several specialists to a complex problem. The guide makes the same claim for its reference architectures at both ends. It says that they are blueprints for deploying Claude-powered AI agents that are secure, scalable and seamlessly integrated with the institution's existing technology landscape, whether the institution starts with a focused single-agent deployment or scales to a sophisticated multi-agent ecosystem.